# Routing sheet: who should take this ticket?

A help desk supporting self-hosted Claude Managed Agents can send each report to the person able to fix it. The role names below are examples.

### "Claude answered, then the session froze at a tool call with no error."

Route to whoever operates workers. A worker is the process that runs tools such as `bash`, and one must be polling the session's environment. Without it, the session waits at the first call that needs a worker and resumes when a worker runs that call. If a worker is polling, check whether the session's memory stores failed to mount, which is the other cause of a stall.

### "My `bash` call was denied and I never saw a prompt."

Route to the agent's author. Under the `always_ask` permission policy, the server denies commands with invisible or control characters, because some can hide text. Ask about Windows line endings or pasted non-breaking spaces, and have the agent use escape sequences for such characters.

### "Tools from our MCP server are gone."

Route to the network owner if the MCP server is inside your network, to check that the server may reach a private address. After a `401` error, route to the credential owner: the new session needs a vault holding the MCP server's credential.

### "We restored a backup and the log says `sealed under a different encryption key`."

Route to whoever holds the encryption keys. The old server needs two values and then another start:

| Variable | Value for a restore |
|---|---|
| `CMA_STORE__CREDENTIALS_ENCRYPTION_KEY` | The newest key |
| `CMA_STORE__CREDENTIALS_ENCRYPTION_KEYS_RETIRING` | The key in use at backup time |

They belong in the `cma-server-keys` Secret on Kubernetes or the old `.env` on Docker Compose.